**Values of `updates[].type` on `platform_oauth_app_updated`**

`type`, inside an entry of the `updates` array on the `platform_oauth_app_updated` activity, names the OAuth app field that changed. The activity comes from the Claude Compliance API feed, `GET /v1/compliance/activities`, and the field takes one of these 14 values:

- `apple_ios_attestation_environment`
- `apple_ios_bundles`
- `client_federation_rule_id`
- `display_name`
- `homepage_uri`
- `logo_image_sha256`
- `logo_uri`
- `name`
- `redirect_uris`
- `scopes`
- `status`
- `unspecified`
- `user_restrictions`
- `verification_status`